**Q: I'm a junior associate and just got handed a data room with hundreds of files. Is there a Claude product that can actually do a first pass on M&A diligence, or is it only good for summarizing one contract at a time?**

Claude Cowork handles this as a full task. M&A data room diligence is one of its legal use cases: you connect the data room, and Claude reads the documents in it, flags the material issues, and drafts the diligence summary. Every line of that summary is cited to the document it came from, so you can open the underlying contract and check a finding yourself. The work covers the connected room as a whole, which means you don't have to feed Claude the files one by one.